**Q: A colleague told me that TARA, the road appraisal tool from a Code with Claude session, finishes a job in minutes for just a few dollars. That sounds too cheap. Did she have it right?**

She did, going by the Code with Claude session description. It says that TARA, an AI tool built with Claude Code by a transport engineer in Kampala, goes from dashcam footage to a complete economic road appraisal in 5 minutes for $6. For comparison, the same description says that road appraisal otherwise takes weeks and costs tens of thousands of dollars. Both sets of figures are the session description's own claims.